**Prompt caching: what gets the lower price and what does not**

Prompt caching cuts Claude API costs for context that appears in request after request, for example a 50KB document placed in the `system` prompt. Two limits define the saving. The first request is charged at full cost. On the requests that follow, only the cached portion is cheaper, so content outside the cache receives no discount. Reading from the cache has a price that depends on the model, which means no single savings figure applies to every Claude model.